**I assumed an LLM judge only passes answers that closely match the reference text. My RAG answers are longer and worded differently, so wouldn't they all fail?**

Not under the grading seen in the Claude Cookbook's Retrieval Augmented Generation (RAG) guide, published July 2, 2024 and run on older models. In its recorded end-to-end evaluation, the judge, Claude 3.5 Sonnet, graded answers from Claude 3 Haiku on substance rather than wording. Different phrasing, a different order or extra detail still earned a correct mark under two conditions: the answer kept all critical information from the reference answer, and it contradicted none of it. One answer about Voyage embedding similarity was reordered, rephrased and slightly more detailed than the reference, and it passed because the technical content was identical.